Pitch Agent is a plugin listed on the Claude marketplace at claude.com/marketplace/plugins/pitch-agent. Its listing summarizes the plugin in one line: "Comps, precedents, LBO to a branded pitch deck, end to end". Comps are comparable company analyses, precedents are precedent transactions, and LBO stands for leveraged buyout. By the listing's account, the plugin starts from those valuation inputs and finishes with a pitch deck that carries branding.